**Q: I know Claude Code can run my command to refresh expired Bedrock credentials. Is that AWS-only, or is there something for Google Cloud?**

Google Cloud has its own key. `gcpAuthRefresh` refreshes Google Cloud credentials with a command that you supply. The Bedrock key you're thinking of is `awsAuthRefresh`, which refreshes expired Bedrock credentials in `.aws` with your own command.

`gcpAuthRefresh` has the scope `Any file`, so you can place it in your user file `~/.claude/settings.json`, a project's `.claude/settings.json`, `.claude/settings.local.json`, or the managed settings your organization deploys.